`adata.obs["batch"]` and `adata.var["highly_variable"]` are the two AnnData fields that the scvi-tools data preparation reference in Anthropic's Bio-Research plugin recommends without requiring them. The first is a cell metadata column holding batch or sample identifiers. The second is a gene metadata column holding a boolean mask of highly variable genes (HVGs).

```python
adata.obs["batch"]            # batch/sample identifiers
adata.var["highly_variable"]  # HVG boolean mask
```